**Q: If MCP's client credentials proposal left the JWT details open, did it at least hint at which standards might fill them in?**

It named two. SEP-1046, the Model Context Protocol (MCP) proposal created on 2025-07-23, pointed to WIMSE Headless JWT Authentication for specifying the contents of the JWT, and to Client ID Metadata for specifying the JWKS URI used to validate it. Both relate to JWT Assertions as per RFC 7523, the recommended option in the OAuth client credentials flow. The proposal intentionally left extensibility for these future profiles instead of defining the details itself, pending their maturity. SEP-1046 is a Final historical record, so the current MCP specification and changelog determine what is required today.